**Could someone show the PHP loop for building my own cached tool results?**

With the Claude PHP SDK's tool runner (beta), iterate the runner and look for `BetaToolUseBlock` items, which are Claude's tool calls. Run the tool for each one and build a `tool_result` carrying `cache_control` for prompt caching. Then push the assistant message followed by a user message holding the results. Here `$runner` comes from `$client->beta->messages->toolRunner(...)` and `$searchDocuments` is your tool.

```php
foreach ($runner as $message) {
    $toolResults = [];
    foreach ($message->content as $block) {
        if ($block instanceof \Anthropic\Beta\Messages\BetaToolUseBlock) {
            $toolResults[] = [
                'type' => 'tool_result',
                'tool_use_id' => $block->id,
                'content' => $searchDocuments->run($block->input),
                'cache_control' => ['type' => 'ephemeral'],
            ];
        }
    }

    if ($toolResults !== []) {
        $runner->pushMessages(
            ['role' => 'assistant', 'content' => $message->content],
            ['role' => 'user', 'content' => $toolResults],
        );
    }
}
```

Pushing makes the runner skip its automatic append for that turn.